**Q: Who is each flavor of MCP tunnel meant for? I can't tell whether my sales team and my backend service need the same one.**

They need different ones. An MCP tunnel gives Claude a path to a private Model Context Protocol (MCP) server, and it comes in two product versions:

- **Claude Platform** (research preview) serves apps and agents that you build with the Messages API or Managed Agents. A backend service built on either belongs here.
- **Claude Enterprise** serves your organization's members who work in claude.ai. That covers a sales team working in claude.ai.

If both are going to use the same private server, get access and set up a tunnel in each product.